**Handoff message: Azure Key Vault key for our Claude Platform workspace**

Hi Priya,

You're taking over the customer-managed encryption key (CMEK) setup, which we're running through the Claude Platform Admin API with the Python SDK. Here is where things stand.

Please confirm three organization-level items before making any call. CMEK has to be turned on for our organization, the Compliance API has to be on, and Anthropic has to have approved us for Access Transparency.

Our key is in Azure Key Vault. To register it, `external_keys.create` needs a `provider_config` with `"type": "azure"` and three more entries: `vault_uri` for the vault's address, `key_name` for the name of the key, and `tenant_id` for the vault's tenant ID.

```python
client = anthropic.Anthropic()

external_key = client.organization.external_keys.create(
    display_name="<friendly-name>",
    geo="us",
    provider_config={
        "type": "azure",
        "vault_uri": "https://<your-vault-name>.vault.azure.net/",
        "key_name": "<your-key-name>",
        "tenant_id": "<your-tenant-id>",
    },
)
```

Run `client.organization.external_keys.validate("ekey_<id>")` with the returned ID and check that `status` is `success`.

The last call is where I expect you to look in the wrong place. Attaching is done from the workspace side, as an update that sets `external_key_id`:

```python
workspace = client.organization.workspaces.update(
    "<workspace-id>", external_key_id="ekey_<id>"
)
print(f"external_key_id: {workspace.external_key_id}")
```

The workspace object that comes back shows the attached key's ID in that same field, so the printed line is your confirmation. Check the workspace ID carefully first, because this update can't be undone, and Anthropic can't recover the protected data if the key is ever deleted.

Thanks,
Daniel